**Briefing: feature clients in the Zoom Video SDK for Web**

*Scope.* This briefing covers chat, recording, transcription and the command channel as they appear in the Video SDK for Web architecture guide of the partner-built Zoom plugin, a Claude plugin in Anthropic's knowledge-work-plugins repository.

*What a feature client is.* Camera, audio and screen-sharing methods live on the media stream. The four features here are reached another way: the main client, created with `ZoomVideo.createClient()`, hands out a separate object for each one. Those objects are the feature clients.

*The four getters.* Chat comes from `client.getChatClient()`. Recording comes from `client.getRecordingClient()`. For transcription the getter is `client.getLiveTranscriptionClient()`, and for the command channel it is `client.getCommandClient()`.

*What each one does in the guide's examples.* The chat client sends a message with `send()`. The recording client begins a cloud recording with `startCloudRecording()`, and the transcription client begins live transcription with `startLiveTranscription()`. All three calls are awaited.

```javascript
const chatClient = client.getChatClient();
await chatClient.send('Hello!');

const recordingClient = client.getRecordingClient();
await recordingClient.startCloudRecording();

const transcriptionClient = client.getLiveTranscriptionClient();
await transcriptionClient.startLiveTranscription();
```

*The command channel.* Like the chat client, the command client has a `send()` method, which it uses to send data. The guide's example payload is an object turned into a string with `JSON.stringify`, carrying a `type` of `'reaction'` and a thumbs-up emoji.

```javascript
const commandClient = client.getCommandClient();
await commandClient.send(JSON.stringify({ type: 'reaction', emoji: '👍' }));
```